**`gh auth logout` and a running GitHub connector in Claude Desktop**

`gh auth logout` signs the user out of GitHub CLI, but it does not cut off a local GitHub connector that is already running in Claude Desktop on third-party inference.

```bash
gh auth logout
```

The running connector keeps its access until the user clicks **Disconnect** or quits Claude Desktop. This holds when the built-in connector uses the GitHub CLI sign-in, which is the case in version 20.10192.0 or later for an entry with no `clientId`.